**Q: The last directory list I worked was full of closed businesses. What does the lead-finder skill in the Small Business plugin do about that?**

Anthropic's lead-finder skill puts a verification step before any row goes on the list. Claude is told to confirm that the company still exists and still matches the profile, by checking that its website resolves and that the business looks active. The skill's reasoning matches your experience: directories go stale, businesses close, and a list with dead companies on it "gets abandoned after the third bounce." It describes the check as quick, and as the difference between a list that gets worked and one that gets deleted.